A data engineer at a streaming service wants to print every channel in one Slack workspace where Claude Tag is set up, and has begun a manual loop around cursors.

With the Python SDK, the loop is built in. For the Claude Tag API (beta, Claude Enterprise organizations only), the SDK's auto-paginating iterator fetches further pages as needed:

```python
client = anthropic.Anthropic()

channels = client.beta.organization.claude_tag.slack_channels.list(
    slack_workspace_id="T01ABCD2EFG"
)

for channel in channels:
    print(f"{channel.id}: {channel.slack.channel_id}")
```

Because `slack_workspace_id` is a query parameter here, it takes Slack's own workspace ID. Each line prints the API's channel ID, then Slack's.

The `ant` CLI also requests more pages automatically. In both, `limit` sets the page size and does not cap the total returned. Only with cURL, or the CLI's `--format raw`, does the caller request each page by hand.